**Tempted to tidy up an earlier message?**

Partway through a multi-turn session, a developer might want to shorten an old tool result or fix a typo in the user's first question before sending the next Claude API request. In an agent that uses thinking, leave those entries alone and put anything new in a fresh message at the end of `messages`. Each thinking block in the history is bound to whatever came before it, so the earlier content has to remain intact. That binding is called preserved thinking.